**I keep re-uploading our style guide and re-explaining the same rules to Claude for one client. Is there a better way?**

Make a Project. In Claude, a Project is a place for one ongoing piece of work. Add the files Claude should always have on hand, such as that style guide, and write a few lines of instruction covering things like the brand voice, the format and whatever must never be forgotten. Each conversation inside the Project then begins already knowing those files and rules. Repeatedly uploading the same files or repeating the same explanations is exactly the signal that a Project is the right choice.